# Version guide: how Claude Code authentication failures changed across releases

Old logs and machines on older releases show authentication behavior that current Claude Code no longer has. Four version boundaries explain the differences below.

**v2.1.225: `CLAUDE_CODE_OAUTH_TOKEN` handling.** This environment variable holds a long-lived token. Before v2.1.225, Claude Code could overwrite its value in the middle of a session with the short-lived access token from a stored login. When that short-lived token expired, 401 errors returned. Current Claude Code keeps sending the value that was set.

**v2.1.238: Remote Control in hosted sessions.** Remote Control is a live connection that Claude Code maintains for a local session. When the Claude desktop app or an IDE hosts the session and that app signs out or switches accounts, Claude Code now sends it a line that begins `Remote Control stopped — the app running this session`. Before v2.1.238, the app received the `run /login` messages meant for a failed Remote Control login refresh in both situations.

**v2.1.287: the revoked-token message in automation.** In non-interactive mode (`-p`) and the Agent SDK, a revoked OAuth token now produces text that starts with `Failed to authenticate: OAuth token revoked.` Earlier releases printed this line:

```text
Your account does not have access to Claude. Please login again or contact your administrator.
```

**v2.1.304: tool search behind an LLM gateway.** Before this release, tool search stayed off behind a gateway unless `ENABLE_TOOL_SEARCH` turned it on. By default, Claude Code now sends `defer_loading` tool fields and `tool_reference` blocks, together with the `anthropic-beta` header that enables them. If every request fails with a `401` although the gateway has the credential it expects, confirm that the gateway and its upstream accept those fields.